The `idle` state of a Claude Managed Agents (beta) session is no guarantee that its output files are already visible through the Files API. Files show up in the list shortly after the agent finishes writing them, which is sometimes a few seconds after the session has gone idle. When an expected file is absent, wait briefly and repeat the list call. A file that is present in the list has finished uploading.